**Choosing folders to skip in a nightly backup**

Darnell writes the backup job for a small architecture firm and plans to copy each user's whole Claude data folder every night. While listing its contents, he notices several folders with "Crashpad" in their names and isn't sure whether they belong in the copy.

They don't. When Claude Desktop on third-party (3P) crashes, it can write a crash dump to `Crashpad/`, `Crashpad-local/`, or `Crashpad-log/` in its application-data directory, the folder where the app keeps its data on the device. A dump isn't encrypted, and it can hold conversation text or a credential. A fourth folder, `sentry/queue/`, holds crash reports that haven't been sent.

Darnell adds these four paths, relative to the application-data directory, to the job's exclusion list:

```text
Crashpad/
Crashpad-local/
Crashpad-log/
sentry/queue/
```